**Protecting accounts and projects that hold the proxy's infrastructure**

An AWS account or Google Cloud project needs special treatment if it contains the self-hosted Agent Proxy for Claude Code, that proxy's identity or secrets, a runner, or the orchestrator. Any one of these is enough. In such an account or project, rights to manage VMs and rights to deploy or run code must be withheld from the proxy's cloud identity. Sessions use that identity whenever their calls go through an `aws_credentials` or `gcp_access_token` entry.